**Setting up and inspecting memory stores from Python (beta)**

A new memory store comes from a POST to /v1/memory_stores, and the existing ones are enumerated with a GET on the same path, which yields `SyncPageCursor[BetaManagedAgentsMemoryStore]`. An individual store is addressed at /v1/memory_stores/{memory_store_id}, where GET fetches it and POST modifies it. Creating, fetching and modifying all hand back a `BetaManagedAgentsMemoryStore`. The Anthropic Python SDK groups these beta calls under `client.beta.memory_stores` on its client object, as `create`, `list`, `retrieve` and `update`.

```python
fetched = client.beta.memory_stores.retrieve(memory_store_id)
modified = client.beta.memory_stores.update(memory_store_id, **params)  # keyword arguments
```